Sam found a web page describing an agent design he wants to reproduce with Managed Agents, and he has been copying its steps into configuration by hand. His colleague Noor wants something else: a working start from one of the Console's ready-made templates.

One command in Claude Code serves both. Version 2.1.290 (October 5, 2026) added `/claude-api managed-agents-onboard`, which accepts two kinds of argument. Given a URL, it sets up the Managed Agents pattern that the page describes as `ant apply` files. Given a quickstart name, it builds that Console quickstart template with the `ant` CLI, a command-line tool.

```
/claude-api managed-agents-onboard <url>
/claude-api managed-agents-onboard deep-researcher
```

Sam uses the first form and puts his page's address in place of `<url>`. Noor uses the second, since `deep-researcher` is one example of a quickstart name.